**"TLS certificate changed during sign-in" from Claude Code**

*Halfway through `/login` to our Claude apps gateway, Claude Code stopped with `The gateway's TLS certificate changed during sign-in: it no longer matches the one you trusted`. I trusted it a minute earlier, so how can it have changed?*

One of the sign-in requests reached a server whose certificate differs from the one you accepted when `/login` started. Three things cause this: gateway replicas behind one address that serve different certificates, TLS interception somewhere on the network path, or a certificate rotation that happened while your sign-in was in progress. The gateway's operator should serve one certificate for the hostname. After that, start the sign-in again and review the new certificate when Claude Code shows the trust prompt.